Noor's support tool shows Claude's clarifying questions to support staff and records which button they click. She stores the clicks as position numbers, such as question 0, option 1, and now has to send them back.

The Claude Agent SDK expects text for both parts. To answer an `AskUserQuestion` call, which is how Claude asks clarifying questions, the application builds an `answers` object. Each key is the question's `question` text, and each value is the `label` of the option that the user selected:

```json
"answers": {
  "How should I format the output?": "Summary"
}
```

Here `"How should I format the output?"` comes from the `question` field and `"Summary"` from the chosen option's `label`. Noor converts her stored positions into those two strings. Her `canUseTool` callback (`can_use_tool` in Python) then returns `answers`, together with the original `questions` array, in the updated input of an allow result.